# Meeting report scopes in the Zoom plugin's reference

`report:read:meeting` and five related granular OAuth scopes cover Zoom's meeting report endpoints in `granular-scopes.md`, part of the partner-built Zoom plugin for Claude in anthropics/knowledge-work-plugins. Each string below is listed only with an `:admin` or `:master` suffix added, as in `report:read:meeting_qna:admin`. The right column names the report that the scope is paired with.

```
report:read:meeting                    meeting detail reports
report:read:list_meeting_participants  meeting participant reports
report:read:list_meeting_polls         meeting poll reports
report:read:meeting_qna                meeting Q&A report
report:read:meeting_survey             meeting survey report
report:read:meeting_activity_log       meeting activities report
```